**Claude Models on Google Cloud (Anthropic managed): which heading in the portal has the ZDR terms?**

*My manager wants the terms for offering zero data retention (ZDR) to our customers. We accepted some ZDR terms before I joined.*

Start with that history: ask your Anthropic account team whether you need to accept new terms. Then look in the Verification Portal under **Platform Zero Data Retention terms** for terms that cover your end customers' traffic. The portal page is https://portal.anthropic.com/programs/platform-terms, but an organization on Claude Models on Google Cloud (Anthropic managed) opens the portal from the Claude Console, as does one on Claude Platform on AWS. Since you're on a cloud platform, also contact the account team before accepting, because they might need to set up access.